**Which kinds of failure make the platform halt a schedule by itself, and where do I read why?**

A scheduled deployment in Claude Managed Agents (beta) is paused automatically when a trigger meets an unrecoverable error while creating the session. Examples are an archived subagent that the agent still references (`agent_archived_error`), an archived environment, and an archived vault. In each of these the trigger records a failed deployment run and then pauses the deployment.

The cause appears in two places with the same value: the failed run's `error.type`, and the deployment's `paused_reason.error.type`, which mirrors it. Reading the deployment is enough to get the error type. To see the message as well, list the failed runs with the Python SDK:

```python
for run in client.beta.deployment_runs.list(
    deployment_id=deployment.id,
    has_error=True,
):
    print(run.created_at, run.error.type, run.error.message)
```